A split transaction is a single purchase divided across multiple general ledger (GL) categories. The gotchas reference of the month-end-prep skill, part of Anthropic's small-business plugin, explains that a QuickBooks export shows such a purchase as multiple rows with the same vendor and date but different amounts. The rows share one `TxnID`, the QuickBooks transaction id, and are never duplicates. Flagging them as duplicates, the reference warns, sends the business owner "on a wild goose chase."